**How do I let Claude manage a project's work across several threads and repos in Claude Desktop on 3P? Is it a single toggle?**

It takes two keys. The boolean managed-configuration key `projectCoordinatorEnabled` ("Project coordinator", since version 18.57950.1) lets Claude coordinate your organization's projects, working across threads, files, and repositories. It needs `projectsEnabled`, the key that allows projects at all, to be on too.

A third key affects which mode the coordinator's work runs in. With `autoModeEnabled`, project chats and their threads normally run in Auto mode, unless a user picks another mode. Keep that in mind if your configuration already has `autoModeEnabled` on when you enable the coordinator.